A developer maintains a command-line writing assistant that lets users pick a Claude model. Inside the repository sits a hand-typed table of how much text each model accepts and returns, and someone has to remember to edit it whenever the list of models changes.

The Models API replaces that chore. It lets code query a model's limits and capabilities programmatically, and that includes Claude Opus 5.5, whose Claude API model ID is `claude-opus-5-5`. The assistant can ask the Models API instead of reading its own table.

The hand-typed row for Opus 5.5 holds values such as a 1M-token context window and 128K max output on the synchronous Messages API. Since Opus 5.5 is a legacy model and Claude Opus 5.6 is the current Opus, users may switch, and querying limits avoids depending on a manually updated table.